A Claude Desktop bootstrap server is an HTTPS endpoint you host that authenticates each user and returns that user's configuration as JSON. For availability, run it across multiple replicas or regions behind a load balancer. When the configuration data lives in a database, a read replica of that store improves availability without caching any responses. Response caching is not something to rely on for availability here, because each response belongs to one user and carries credentials.